A skill, in Claude, is a set of written instructions that Claude opens when a job matches it. A skill for editing paragraphs, for example, holds the rules to follow, and Claude opens it when asked to edit for clarity. The Claude Academy course AI Fluency for Scientists (beta) has learners create and test that kind of skill in a hands-on exercise.